Tracing what a compromised key did on the Claude Compliance API takes one filter in the request and two checks in your own code. For each returned activity, test these conditions:

```
actor.type == "api_actor"
actor.api_key_id == <ID of the compromised key>
```

Activities that pass both belong to that key. Gaps are possible, because not every call is recorded in the Activity Feed, even a successful one. The request-side filter that selects the right activity type is `activity_types[]=compliance_api_accessed`.